# Design note: one deployment-update script for three platforms

**Goal.** A shell script updates Claude Managed Agents deployments, the configured agent instances that can run on a schedule, through the beta endpoint `POST /v1/deployments/{deployment_id}`. It has to work on the direct Claude API, on Claude Platform on AWS and on Google Cloud (Anthropic managed), since Update Deployment can be called on all three.

**Shared layer.** Anthropic's example requests use the same JSON body on every platform, along with the same `Content-Type`, `anthropic-version` and `anthropic-beta` headers. The script therefore builds these once.

**Platform layer.** URL and authentication differ, and so does the handling of the workspace:

| Platform | Host | Authentication | Workspace ID in the example |
|---|---|---|---|
| Claude API | `api.anthropic.com` | `Authorization: Bearer $ANTHROPIC_API_KEY` | not sent |
| Claude Platform on AWS | `aws-external-anthropic.$AWS_REGION.api.aws` | SigV4 signing plus `x-amz-security-token` | `anthropic-workspace-id` header |
| Google Cloud (Anthropic managed) | `claude.googleapis.com` | bearer token from `gcloud auth application-default print-access-token` | URL path |

**Decision 1.** The workspace ID is handed to the platform layer and not treated as a common header. The AWS branch emits `-H "anthropic-workspace-id: $ANTHROPIC_AWS_WORKSPACE_ID"`, while the Google Cloud branch writes `workspaces/$ANTHROPIC_GOOGLE_CLOUD_WORKSPACE_ID` into the path.

**Decision 2.** Authentication is modelled as a list of curl arguments, because a single token string does not cover AWS. That branch needs `--aws-sigv4 "aws:amz:$AWS_REGION:aws-external-anthropic"`, `--user "$AWS_ACCESS_KEY_ID:$AWS_SECRET_ACCESS_KEY"` and `-H "x-amz-security-token: $AWS_SESSION_TOKEN"`. The other two branches each contribute one `Authorization` header.